# Incident review: a new key that did not add Compliance API capacity

**What happened.** Two teams in organizations linked to the same parent ran Compliance API exports at the same hour. One used a Compliance Access Key, and the other used its organization's Admin API key. Each sent about 350 requests per minute, and both received 429 responses of type `rate_limit_error`. Creating a third key changed nothing.

**Root cause.** The limit of 600 requests per minute belongs to the parent organization. Compliance Access Keys and the Admin API keys of all linked organizations draw on that single budget, whichever `/v1/compliance/*` endpoint they call. A standalone Claude Console organization has no parent, so its 600 requests apply to the organization itself and are shared among its Admin API keys.

**Causes ruled out.** A 429 can also come from other per-parent limits, none of which these jobs touched:

- the remote session endpoints' second request budget
- the lower limit on the remote session list with `order_by=updated_at`
- the Security posture endpoint's own lower limit
- the separate delete budget, which a project or file delete in the new projects experience can exhaust

The jobs also didn't call the local session messages endpoint. On a very large session it might return the 429 "Server busy reading large transcripts", which is neither a rate limit nor a limit on the organization.

**Actions.**

1. Stagger the two exports.
2. Sleep for the seconds given in `retry-after`, even when that runs slightly past `anthropic-ratelimit-requests-reset`. Without the header, back off from 1 second, doubling to at most 60.
3. Ask the Anthropic representative for a higher limit if both jobs must overlap.